**How the Ruby SDK avoids clashing with `Kernel#system` and `Kernel#send`**

Ruby already has methods named `system` and `send`, and an SDK that reused those names would shadow them. Anthropic's Ruby SDK sidesteps the clash by adding an underscore at the end. In Claude Managed Agents code, the keyword is therefore written `system_:` and the method call is written `send_(`. An agent update shows the keyword form:

```ruby
updated_agent = client.beta.agents.update(
  agent.id,
  version: agent.version,
  system_: "You are a helpful coding agent. Always write tests."
)
```